Out of the box, URLs that Claude requests through the beta browser toolset of the Anthropic Python or TypeScript SDK go unchecked by the SDK. That default is tolerable only with a throwaway browser. For anything else, put a check in place before running your driver (the class that controls the browser). The check that fills this gap is the URL policy, which you author yourself and the SDK then applies.